# How to build a `triggerCommit` call in Tres Finance

In Tres Finance, a commit is the job that pulls on-chain data for wallets an organization has already onboarded. The `tres-data-collection-commit` skill, part of the TRES Finance plugin for Claude Code, has Claude start one as follows.

**1. Get approval first.** Claude prints a short plain-text summary naming the org, the collection mode and the wallets, then asks for explicit confirmation. It proceeds only on an affirmative reply such as `yes`, `confirm` or `go ahead`. Any other answer is read as "not yet", and Claude asks what to change.

**2. Send the mutation through the TRES MCP `execute` tool.**

```graphql
mutation TriggerCommit(
  $balancesOnly: Boolean
  $internalAccountIds: [ID]
) {
  triggerCommit(
    balancesOnly: $balancesOnly
    internalAccountIds: $internalAccountIds
  ) {
    status
    message
    commitId
  }
}
```

**3. Fill in the two variables.**

| Variable | Value |
|---|---|
| `balancesOnly` | `true` for balances only, `false` for full data collection |
| `internalAccountIds` | `null` for all wallets, or an array of wallet IDs for specific ones |

**4. Check the spelling of the keys.** Every variable key must be camelCase, as in `balancesOnly` and `internalAccountIds`, because the TRES GraphQL API rejects snake_case.

**5. Leave the optional arguments out by default.** The skill tells Claude not to pass `fromDate`, `toDate` or `commitId` unless the user specifically asked for a date range or for a retry of a specific commit. Omitting them lets Tres pick the defaults. If the user does want a date range, Claude passes `fromDate` and `toDate` in ISO 8601 UTC and confirms the range in the summary before the mutation runs.